To find out whether the speed-distance trade-off of a planet's orbit also applies to a comet on a very eccentric path, a student can tell Claude: "Rebuild the same visual with that orbit instead and show me what changes." Claude keeps the three panels and swaps the input, so what stays constant and what moves are both visible. This is how redrawing an inline visual works in a Claude chat.